Half of the keyless setup is done at a farm-equipment marketplace: GitHub Actions is registered as a token issuer (`issuer`), and a service account (`sa`) exists. Nothing yet says which jobs may act as that account.

A workload identity federation rule makes the link. The Claude Platform Admin API creates it, in Python SDK releases from August 26, 2026 on, and accepts only an `org:admin` OAuth token for the call:

```python
client.beta.organization.federation.rules.create(
    name="gha-deploy",
    issuer_id=issuer.id,
    match={"audience": "https://api.anthropic.com",
           "claims": {"repository_id": "<repo-id>", "repository_owner_id": "<owner-id>",
                      "ref": "refs/heads/main", "event_name": "push"}},
    target={"type": "service_account", "service_account_id": sa.id},
    workspace_id="wrkspc_...",
    oauth_scope="workspace:developer",
    token_lifetime_seconds=600,
)
```

`match` selects the issuer's tokens and `target` names the service account they map to. The remaining fields give the workspace, the scope and a 600-second token lifetime. The workflow must request that audience. Any job started by a push to main matches, so main needs protection, and token exchange needs the service account in the rule's workspace.